A Claude Console API key belongs to the Console organization in which it was created, and that organization is separate from a company's claude.ai Team or Enterprise organization. Claude Code gives each session the managed settings of whichever organization owns the credential used to authenticate. Server-managed settings configured in claude.ai Admin Settings therefore don't reach a session that authenticates with a Console key, such as a CI job running on the company's key.